Oskar builds internal tools for a retail chain. He mentions `@claude` on a pull request and nothing starts in the Actions tab. Because his team recently moved the workflow to Microsoft Foundry, he begins hunting for Azure-specific fixes.

He can stop searching by provider. In Claude Code GitHub Actions, trigger and CI problems behave the same with a cloud provider as when the action calls the Claude API, which is its default. This holds for Microsoft Foundry, Amazon Bedrock, and Google Cloud's Agent Platform. The help that applies is the troubleshooting guidance on the main Claude Code GitHub Actions page and the FAQ in the `anthropics/claude-code-action` repository on GitHub.

The other common failure is an authentication error, which usually points to an OpenID Connect (OIDC) misconfiguration. For that case, Oskar would check the `id-token: write` permission, the trust configuration's repository condition, and the workflow's secret names.